Dr. Okafor manages a mixed research group and is deciding which Claude add-ons to recommend to whom. Her team includes a bioinformatician, two single-cell genomics researchers, a data scientist who recently started handling their sequencing output, and a project coordinator who never touches the data.

The single-cell-rna-qc skill, which lets Claude perform quality control on single-cell RNA-seq data, has a clear audience. It is designed for bioinformaticians, computational biologists, single-cell genomics researchers and data scientists who work with single-cell RNA-seq data. The first four people on her list match that description; the coordinator does not.

She points those four to the skill's ZIP download. Each can install it in Claude Code under `~/.claude/skills/`, or add it in Claude.ai through skills, Add and the upload option. The skill handles .h5ad and .h5 files.